A replacement Helm install on a Claude Enterprise MCP tunnel may run with a smaller count than the install that it replaced, for example `1` beside a default install that had two tunnel clients. With the first install gone after a certificate option change, you may bring the second install up to the value that the first one used. This is optional: increase `gateway.replicaCount` on the second install, then apply the change.